The Black Diamond plugin for Claude, which serves client, portfolio, and performance data to advisors, covers four kinds of data retrieval in its marketplace listing. Users can look up clients and accounts. They can pull performance and holdings, with detail going down to the tax lot. They can also track private fund activity and review fees and transactions.